On her first day maintaining a wedding-seating planner built on Claude, a developer asks where the records kept for safety purposes end up. Two colleagues give different answers, because they have different setups in mind.

An organization can handle Claude safety data in three ways, and each treats Sealed Safety Data (prompts, responses, and model reasoning, encrypted in Anthropic's format) differently:

- **Anthropic managed**, the default, keeps it in Anthropic-managed storage.
- **Enterprise Frontier Safeguards (EFS)**, a Zero Data Retention (ZDR) option in beta for eligible organizations, writes it to a bucket in the customer's own cloud account.
- **Legacy ZDR** does not retain it.

To answer her question, she has to learn which of the three applies. If the company has no Legacy ZDR arrangement and never configured EFS, the default holds and the data is in Anthropic-managed storage.